**Confirm** is the last click when attaching a customer-managed encryption key (CMEK) to a Claude Platform workspace, a step that can't be undone. In the Claude Console, select the workspace from the dropdown menu at the top of the Data retention page. Under **Encryption key**, select the key and click **Save**. Select the checkbox confirming that you have read the CMEK documentation, then click **Confirm**. Afterward the key can't be removed or replaced. Organizations with legacy zero data retention (Legacy ZDR) have two additional actions.